**Why did Workato pick Claude?**

Performance and trust drove the choice, according to Anthropic's case study on Workato, the agentic orchestration company. Adam Seligman, Workato's Chief Technology Officer, said the company had found Claude "exceptional at maintaining context across complex workflows." He also called it "one of the few models we trust to handle sensitive, enterprise-grade actions safely," and singled out two areas in particular: financial approval, and work with Workato Enterprise MCP servers, which are Workato's fully managed connections between Claude and business systems. These are Seligman's assessments from Workato's own experience with Claude.